Status 200 came back, so a knitting-pattern assistant swapped its chat history for the response and carried on with nothing: no stitch counts, no yarn choice. Its Python backend uses on-demand compaction on the Claude API (beta, header `compact-2026-09-04`), where a request with the `compaction` parameter returns a summary block in place of a reply.

The status code doesn't prove that a summary exists. One is produced only when the summarization call ends normally, writes text and makes no tool call. In any other case the response is still a 200 with empty `content`, and `stop_reason` holds the value that call ended with. Test it before touching the block:

```python
summary = client.beta.messages.create(
    model="claude-opus-5-6",
    max_tokens=16000,
    system=SYSTEM,
    betas=["compact-2026-09-04"],
    messages=history,
    compaction={"type": "summarize"},
)
if summary.stop_reason == "compaction":
    history = [{"role": "assistant", "content": summary.content}]
```

With any other value, the history stays as it was.